**We push hooks through managed settings. Will our hook scripts end up in the telemetry backend?**

Not through this attribute. When `OTEL_LOG_MANAGED_SETTINGS=1` adds `managed_settings.settings` to Claude Code's `claude_code.managed_settings_resolved` event (v2.1.274 or later), hooks get the same redaction as other settings. Fields that hold a number or one of a fixed set of options, such as `type` and `timeout`, remain readable. Each command, each URL, each `matcher` and each `if` condition is replaced by `"[REDACTED]"`.

In practice you can see what type a managed hook is and what timeout it has, but not what it runs, which address it calls or what it matches.